Suppose one Claude response holds three browser calls, `navigate`, `left_click` and `screenshot`, and the `navigate` fails. A hand-written loop over the beta browser toolset (Python or TypeScript SDK, no tool runner) leaves the click and the screenshot unexecuted, yet sends back three `tool_result` blocks: the failed result for `navigate` and one answer for each skipped call. This behavior isn't a matter of style. Stopping at a turn's first failed call is a requirement of the browser use tool.